Kenji is a solo game developer on the Claude Ultra plan. He is heading into a month of heavy Claude Code work before launch and would like to prepay about $3000 of extra use at the best discount he can get.

Claude usage bundles, which are usage credits bought in advance at a reduced price, cover part of that. Individual Pro, Max and Ultra subscribers can purchase up to $2000 worth of discounted bundles per month. Any usage beyond that limit is billed at standard rates.

The limit is counted in bundle value. Kenji could buy two $1000 bundles, paying $700 for each, and he would then be at the $2000 monthly limit. He should budget the remainder at standard usage credit rates. To purchase, he enables usage credits, opens Settings > Usage and clicks "Buy usage."